**Test plan: properties to verify in a Python meta-summarizer for Claude Opus 5.6**

Meta-summarization means summarizing a long document piece by piece and then merging the partial summaries. Anthropic's legal example exposes it as `summarize_long_document(text, details_to_extract, model="claude-opus-5-6", max_tokens=16000)`, which relies on `summarize_document()`, a helper that makes one request per text. A team that adapts the code can protect its behavior with these checks.

**Chunking, testable offline**

```python
def chunk_text(text, chunk_size=20000):
    return [text[i : i + chunk_size] for i in range(0, len(text), chunk_size)]

text = "ab" * 22500  # 45,000 characters
assert [len(c) for c in chunk_text(text)] == [20000, 20000, 5000]
assert "".join(chunk_text(text)) == text
```

The first assertion confirms that the unit is characters and the default size is 20,000. The second confirms consecutive slices with no overlap and no gaps.

**Request count**

Record calls to `client.messages.create` while running:

```python
long_summary = summarize_long_document(document_text, details_to_extract)
```

Expect one call for each chunk and one closing call. The 45,000-character input should produce four.

**Shared topics**

Confirm that every `summarize_document()` invocation received the caller's `details_to_extract`. Then confirm that the closing prompt contains `"\n".join(details_to_extract)` beneath the line "Focus on these key aspects:". A refactor that feeds the list to only one stage should fail this test.

**Output instructions**

Inspect the closing prompt for three things:

- It requests bullet points nested inside an XML header for each section, with `<parties involved>` around `- Sublessor: [Name]` as the sample.
- It directs Claude to note "Not specified" when the document does not explicitly state something.
- It includes the sentence "Do not preamble."

To exercise the second instruction against the live API, add a topic that your fixture contract never mentions and read what comes back.